A support engineer at a bookkeeping startup, Hannah, is writing a small internal tool to remove a former customer's record from the Claude API. Her spreadsheet has the customer's email address, an internal account number and a long code starting with `uprof_`, and she wonders which one belongs in the URL.

The `uprof_` value is the right one. The Claude API's Delete User Profile endpoint takes one path parameter, `user_profile_id`, which is a string holding the ID of the user profile to delete. These IDs carry the prefix `uprof_`, as in `uprof_011CZkZCu8hGbp5mYRQgUmz9`. The ID goes at the end of the path:

```
DELETE /v1/user_profiles/uprof_011CZkZCu8hGbp5mYRQgUmz9
```

Before Hannah runs the tool, her team's application should already have stopped sending that ID.